In the retail boutique example of the content-strategy skill (Anthropic's Small Business plugin), an "Input data summary" comes before the brief itself. It states total revenue, then ranks product categories by revenue and share of revenue, including the slowest seller, and finally notes which categories are trending up or down month-over-month. In the sample, total revenue over 18 months is USD 67,500, vintage leather jackets lead with USD 18,200 (27%), and vintage hats are slowest at USD 2,100 (3%).